**How do I get OpenTelemetry traces for Claude requests on Google Cloud?**

If you use Claude Models on Google Cloud (Anthropic managed), API tracing has been available there since December 15, 2026. You need the `roles/claude.admin` role. With it, add an OpenTelemetry destination, meaning the place where spans are sent, either in the Claude Console or with the Admin API. The API then exports spans for your requests to that destination. Confirm which Google Cloud offering you're on first: this availability was announced for the Anthropic managed one, and Claude Models on Google Cloud (Google managed) is a separate offering.